The default temperature for new prompts in the Claude Console changed from 0 to 1 on February 24, 2025. Anthropic made the change for consistency with the default temperature in the Claude API. It affected new prompts only, and prompts that had already been saved in the Console were left unchanged.